**Q: We're moving our Claude API app to a current model to cut costs, and we have an eval. Do I just start benchmarking models?**

Audit the existing prompt and request configuration first. Dated prompt content and legacy request parameters corrupt every comparison that follows, so numbers gathered before the cleanup are not worth keeping. The audit has two parts: review the prompt for outdated instructions and scaffolding, and check each request parameter against the current Claude API surface. It is cheap, you run it once, and it removes noise from all later measurements. In an eval-driven cost search it comes after confirming that prompt caching is healthy and before comparing models and effort levels.